**Why the same write gets different treatment across Claude Code permission modes**

A write to repository state or to Claude's own configuration can end four ways in Claude Code. It triggers a prompt in `default` (Manual mode) and in `acceptEdits`, even though `acceptEdits` normally makes file edits without asking. In `auto`, the classifier model that reviews actions decides. `dontAsk` denies the write, and `bypassPermissions` lets it through. `plan` mode has a conditional rule of its own. The small group of locations handled this way, including `.git` and `.claude`, is called protected paths.